**After a background run in Claude Managed Agents, how do I find out which documents never got read?**

Ask for that report before the run starts. A workflow run, part of the Managed Agents beta, is a program the agent writes to spread work over many agents, and the agent's system prompt can say how the run should treat a failure. This instruction covers both surviving the failure and reporting it:

```text
One agent failing must not fail the run. If an agent fails to read a contract, list that contract as not covered. When the run ends, tell me which contracts weren't covered.
```

Swap "contract" for your own document type. Runs require dynamic workflows under the `multiagent_20261001` type, which is unavailable on Amazon Bedrock.